**Issuer URL and `jwks_uri`: what the operator supplies**

The issuer URL and the key set at `jwks_uri` are the two things an authorization server's administrator obtains from the operator of a self-hosted Claude Managed Agents deployment. Both are then trusted for workload authorization grants, the JWTs the deployment trades for access tokens. Handling depends on how the keys arrive. A fetched key set is kept for 5 minutes at most. A pasted one is replaced at once with each whole new set, including in any registered client.